# Troubleshooting: my MCP project privileges are gone

**Symptom.** After time away from the Model Context Protocol (MCP) project, you can no longer use a privilege you once held, such as merge rights, although your name is still in `MAINTAINERS.md`.

**Likely cause.** You were moved to emeritus status. Emeritus role-holders stay recognized in `MAINTAINERS.md` and in release notes, but they have no duties and no privileges.

**Check the rule for your role.**

- *Member.* Three months without contributions may lead to emeritus status. Coming back involves a simplified re-familiarization.
- *Maintainer.* Six months without contributions may lead to emeritus status after Core Maintainer review, and the move revokes merge rights. To return, you repeat the security and governance onboarding.
- *Core Maintainer.* After 6 months without participation in governance or technical decisions, Lead Maintainers conduct a review and may move the person to emeritus status.

In every case the move is something that may happen once the threshold passes.

**A different cause.** A role may also be revoked. The grounds are Code of Conduct violations or sustained non-participation, and revocation follows appropriate review.

**Planning an absence.** You can leave any role for any reason by stepping down. Tell the person you work with, whether that is a WG Lead (working group lead), an IG Facilitator (interest group facilitator), a Maintainer or a Core Maintainer. Hand over your open work, then move to emeritus status. Core Maintainers have an added expectation: they should say early when their availability drops.